When browser sign-in won't complete on a machine, Claude Code can authenticate there through an environment variable, and the right one depends on your account. People without a claude.ai subscription put a Claude Console key in `ANTHROPIC_API_KEY`. Subscribers to claude.ai generate a token on a different machine, one where sign-in succeeds, and set it on the target machine as `CLAUDE_CODE_OAUTH_TOKEN`. The command that prints that token is `claude setup-token`.